**Q: Where does `cache_control` go in a Claude API request? Some people say it's a single top-level field, others say it goes on content blocks. Which is right?**

Both are right, because they describe two forms of prompt caching, the Claude Platform feature that reuses a cached prompt prefix from a recent request to cut processing time and cost.

Putting `cache_control` on individual content blocks gives you explicit cache breakpoints. You pick the blocks yourself, so you choose exactly what is cached.

A single top-level `cache_control` field gives you automatic caching. The cache breakpoint lands on the last cacheable block and moves forward as the conversation grows.

Use explicit breakpoints when you want to decide what the cache holds, and the top-level field when you would like the breakpoint placed for you.